**Q: I recall the agent scores for SK Telecom's Claude tools climbing from the low 3s into the 4s, enough to clear them for deployment. Accurate?**

That matches the reported result. According to Anthropic's case study on SK Telecom (SKT), agent evaluation scores for SKT's Claude-powered solutions increased from 3.3 to the mid-4s, which met SKT's rigorous standards for service deployment. The case study reports this alongside its finding that the solutions greatly improved agent wellbeing and service quality. SKT's two key solutions are In-Call Assist, which gives agents real-time document search and answers, and Post-Call Processing, which automates routine tasks such as summarization and topic classification under human oversight.